**I copied sample code to create customer profiles and never set an access type, assuming the default suits everyone. Our business is reselling API access. Is that fine?**

For a reseller, the default is the wrong type. On Claude Platform, a user profile created without `access_type` is an `application` profile. The Linked billing samples omit the field, so copying them unchanged gives you that type.

An organization that resells API access adds this field to the request that creates the customer's profile:

```json
"access_type": "passthrough"
```

The profile in question is the one you link through Linked billing, the beta feature in which a customer approves your OAuth app so that you can bill Claude API requests to their Claude organization.